Rosa maintains a server for a property management firm. It offers a maintenance-request action, a lease-summary template and tenant documents. The marketing lead asks where the company's pictures can appear: only as one logo, or next to each item?

Both are possible under the Model Context Protocol (MCP) specification, version 2026-07-28. The `icons` property, an array of `Icon` objects that each carry a required `src` URI, can be attached in four places:

* `Implementation`: a visual identifier for the MCP server or client implementation
* `Tool`: a visual representation of the tool's functionality
* `Prompt`: an icon displayed alongside prompt templates
* `Resource`: a visual indicator for different resource types

Rosa can put the company logo on the `Implementation`, a wrench on the maintenance `Tool`, a pen on the lease `Prompt` and a page symbol on each document `Resource`.